A cloud engineer debugging authentication sees that a token is handed to the AWS client of the Anthropic SDK for TypeScript, yet the token does not appear in the outgoing request. This is intended. The CLAUDE.md of the anthropic-sdk-typescript repository says that `AnthropicAws` takes an `authToken`, which the environment helpers pass, and that the client signs instead of sending it.

Her second puzzle concerns a key variable that is set on her machine. She wants to know whether a platform client will pick it up when she has passed an explicit null key. It will not. For platform clients, `apiKey: null` never reads the platform's key variable, so the value sitting in that variable is left unread.